Halima, a site reliability engineer, opens Claude Code on Monday and finds that a plugin she uses for incident notes is gone. She never removed the catalog it came from.

She types `/plugin` in the session and opens the **Errors** tab, where one of these lines explains the gap:

```text
Marketplace "<name>" is not in the allowed marketplace list
Marketplace "<name>" is blocked by enterprise policy
```

A marketplace is a catalog of plugins. The managed settings that stop someone from adding a marketplace source also apply at load time to marketplaces that are already registered. Either the `strictKnownMarketplaces` allowlist doesn't include hers, or the `blockedMarketplaces` blocklist names it, so Claude Code didn't load one or more of its plugins. Both settings belong to the administrator, so Halima sends the error line to them.